A junior developer wants hands-on tutorials about Claude Code, not full courses and not material on other products. He asks Claude to narrow things down for him rather than hand over everything.

The tool for this job is `search_academy`, one of the read-only tools in the Claude Academy connector, which connects Claude to Anthropic's free learning site. It searches across four kinds of Claude Academy content: courses, lessons, tutorials, and use cases. It also has two filters, one for kind and one for product. Those filters match his request directly: kind limits the results to tutorials, and product limits them to Claude Code. He doesn't call the tool himself; he describes what he wants in the chat, and Claude uses `search_academy` to look it up.